When a search on Claude Enterprise finds a session by its title but misses a phrase from inside it, the cause can be that the session was never indexed. With a customer-managed encryption key (CMEK) in place, the title is the only thing that search can match for one kind of session. That kind is the Cowork session in the cloud, which includes cloud runs of scheduled tasks.